**Q: My coworker gets a search box in Claude Code's `/model` menu and I don't. I assumed everyone had one now. Is my install broken?**

Probably not, because the box doesn't appear for everyone. Claude Code 2.1.334 added a search box to `/model`, but it only shows when the list holds more than 25 models. With 25 or fewer, you won't see it, and versions before 2.1.334 don't have it. When it does show, what you type is matched against both model names and model IDs, so either will find an entry. One habit changes as well: with the search box present, press ↓ first to use `s` and the number keys.